Writing an adapter that sends Claude Agent SDK transcripts to your own backend takes only two mandatory methods, `append` for writing and `load` for reading. Listing sessions, listing summaries, deleting, and discovering subkeys are extras. In Python they are `list_sessions`, `list_session_summaries`, `delete`, and `list_subkeys`, and each may be omitted or raise `NotImplementedError`; TypeScript names them `listSessions`, `listSessionSummaries`, `delete`, and `listSubkeys`. This contract is the `SessionStore` type. It and its companion types come from `claude_agent_sdk` in Python and from `@anthropic-ai/claude-agent-sdk` in TypeScript.

```python
from claude_agent_sdk import (
    SessionStore,
    SessionKey,
    SessionStoreEntry,
    SessionSummaryEntry,
)
```